A concise Agent Skill instruction for extracting PDF text takes about 50 tokens. It names the Python library pdfplumber and shows the code:

````markdown
## Extract PDF text

Use pdfplumber for text extraction:

```python
import pdfplumber

with pdfplumber.open("file.pdf") as pdf:
    text = pdf.pages[0].extract_text()
```
````

This version assumes Claude already has information about PDFs and how libraries work. A verbose version of about 150 tokens spends its length describing the PDF format, explaining that a library is required, and noting that it must be installed with pip.